"File-only is the designed path, not the degraded one" is how Claude for Manufacturing treats four inputs that will never have a connector. Downtime events reach the Microsoft 365 folder as CSV from the MES or historian. MES production output, quality system inspection results and planning tool schedules reach it as CSV or XLSX. Assets and maintenance work orders differ, using a CMMS connector with the maintenance export as the alternative. The statement comes from `data-consolidate`, a skill in Anthropic's plugin.